# The Beta Files API in the Anthropic Go SDK

The Anthropic Go SDK (anthropic-sdk-go) exposes the beta Files API through `client.Beta.Files`, where `client` is the SDK client. Five methods make up the service: `Upload`, `List`, `GetMetadata`, `Download` and `Delete`. All five accept a `context.Context` as the first argument and return two values, a result and an `error`.

A file enters the system through `Upload`, which takes `anthropic.BetaFileUploadParams`, sends POST /v1/files and hands back `*anthropic.BetaFileMetadata`. The same path answers a GET when `List` is called with `anthropic.BetaFileListParams`. Its result is `*pagination.PageCursor[anthropic.BetaFileMetadata]`, a page whose elements are file metadata.

The other three methods act on one file, so a `fileID` string comes between the context and the params value. `GetMetadata` requests GET /v1/files/{file_id} and returns `*anthropic.BetaFileMetadata`. The content has its own endpoint: `Download` requests GET /v1/files/{file_id}/content, and its result is a raw `*http.Response`. `Delete` removes the file with DELETE /v1/files/{file_id} and returns `*anthropic.BetaDeletedFile`.

| Method | Params type | Request | Result |
|---|---|---|---|
| `Upload` | `BetaFileUploadParams` | POST /v1/files | `*anthropic.BetaFileMetadata` |
| `List` | `BetaFileListParams` | GET /v1/files | `*pagination.PageCursor[anthropic.BetaFileMetadata]` |
| `GetMetadata` | `BetaFileGetMetadataParams` | GET /v1/files/{file_id} | `*anthropic.BetaFileMetadata` |
| `Download` | `BetaFileDownloadParams` | GET /v1/files/{file_id}/content | `*http.Response` |
| `Delete` | `BetaFileDeleteParams` | DELETE /v1/files/{file_id} | `*anthropic.BetaDeletedFile` |

Every params type in the table belongs to the `anthropic` package.